**Unsure which audience Claude Platform OAuth wants, I figured I'd list both my client ID and the host in `aud` to be safe. Good idea?**

No. The client assertion, the JWT that your identity provider signs to authenticate your app, must name exactly one audience in Claude Platform OAuth (beta). The client ID isn't the right value, and neither is the full URL of the endpoint you're calling.

Open your OAuth app's **Client authentication** tab and copy the **Expected audience**. That value alone goes in `aud`. For an app whose Expected audience is `https://auth.claude.com`, the payload looks like this:

```json
{
  "iss": "https://idp.example.com",
  "sub": "workload:prod:claude-integration-backend",
  "aud": "https://auth.claude.com",
  "iat": 1791230000,
  "exp": 1791230300
}
```